Follow-up questions often depend on how an agent reached its last answer. A small inventory agent on the Claude API, for example, can reason after each tool result and hold on to that reasoning when the user opens a new turn. Thinking with tool use makes this possible, and reasoning placed between the calls is called interleaved thinking. During a tool loop, code that edits, reorders or drops some thinking blocks of a run gets a 400 error.